The groundwork for prompt engineering with Claude has three parts, and Anthropic recommends finishing it first:

1. Define the success criteria for the use case clearly.
2. Set up some ways to test empirically against those criteria.
3. Have a first draft prompt that needs improving.

Prompt engineering then works on that draft. A developer missing these items is advised to spend time establishing them before going further.